**Q: Am I right that Zapier for Real Estate goes beyond lead follow-up and does something once a deal is under contract?**

Yes, it does. When a deal goes under contract, the Zapier for Real Estate plugin can open a loop in Dotloop. The plugin can also post new listings. Both abilities appear in its Claude marketplace listing, next to the lead-handling work: finding and updating contacts, adding notes and tasks, texting new leads and ranking who to call first. The condition the listing attaches to opening the Dotloop loop is the deal going under contract.